**Q: Metrics storage costs rose after we added custom resource attributes to Claude Code. I thought those stayed in the resource block?**

Not by default. Claude Code sends the custom values from `OTEL_RESOURCE_ATTRIBUTES` in the OTLP resource block and also on metric datapoints and events. High-cardinality values, meaning attributes with many distinct values, increase storage cost in your metrics backend when they sit on datapoints. To send the custom attributes in the resource block only, set this variable:

```bash
export OTEL_METRICS_INCLUDE_RESOURCE_ATTRIBUTES=false
```

With that setting, labels such as `department=engineering` still reach your backend in the resource block, but Claude Code no longer attaches them to datapoints and events.